One edition of a penetration-report generator talks to the Claude API directly, and another runs on Claude Platform on AWS. Its developer wants a single function that returns the URL a customer opens to connect their Anthropic organization.

That URL is a Verification Portal enrollment link for the customer's user profile, and the function has to branch by platform. The standard request carries a body:

```
POST /v1/user_profiles/{id}/action_urls

{"action": {"type": "enroll_end_user"}}
```

Claude Platform on AWS uses another path, a beta header and no body:

```
POST /v1/user_profiles/{id}/enrollment_url
anthropic-beta: user-profiles-2026-08-18
```

In both, `{id}` is the user profile's ID. The branches can merge again afterward, because each response includes `url`, the link to hand over, and `expires_at`, the time it stops working.